**Q: Zoom Video SDK for Web: camera on, camera off, change camera. Which calls?**

All of them are methods on Stream, the media object that `VideoClient.getMediaStream()` returns after you join a session. According to the API reference in the partner-built Zoom plugin for Claude, `startVideo(options?)` starts the camera and `stopVideo()` stops it, and each returns an `ExecutedResult`. For a camera picker, `getCameraList()` gives you the cameras as `MediaDevice[]`, `getActiveCamera()` gives the active camera's ID as a string, and `switchCamera(cameraId)` changes to another camera.

```typescript
stream.startVideo();
const cameras = stream.getCameraList();    // MediaDevice[]
const activeId = stream.getActiveCamera(); // string
stream.switchCamera(cameraId);
stream.stopVideo();
```